**Q: I thought `claude plugin update` always targeted my user settings. Do I need `--scope project` for a plugin installed only in this repo?**

Not on Claude Code v2.1.281 or later. A scope is the level a plugin is installed at, and when you leave out `--scope`, `claude plugin update` picks the most specific one where the plugin is installed for your current project. It checks local first, then project, then user, then managed.

What you remember is the older behavior. Before v2.1.281 the command assumed `user`, so a plugin installed only at project or local scope failed with `Plugin "<name>" is not installed at scope user`. On those versions you have to name the scope:

```bash
claude plugin update formatter@my-marketplace --scope project
```